A person who already has a photo or graphic and wants to turn it into a finished piece without leaving Claude can look to the Claude marketplace, where a plugin built for that purpose is listed. The plugin takes existing images as its starting point and completes them. Its name is ZSky, and its listing sits at claude.com/marketplace/plugins/zsky.